**What does the config for switching on an advisor look like in Claude Managed Agents?**

It goes in the agent's `multiagent` block. Claude Managed Agents (CMA) sessions support an advisor, and you enable it as the `advisor` member of that block, with `type` set to `"enabled"` and a `model`. This fragment shows only that member, with the model ID left for you to fill in:

```
"multiagent": {
  "advisor": {"type": "enabled", "model": ...}
}
```

In CMA the advisor is not a tool definition, which sets it apart from the Claude API's advisor tool (beta `advisor-tool-2026-03-01`) that is declared in `tools`. The CMA advisor has no `max_uses`, `max_tokens` or `caching` options.